**All ten of my eval answers ended up being usernames. Is that a problem?**

It misses one of the guidelines. The mcp-builder skill's MCP Server Evaluation Guide, from Anthropic's anthropics/skills repository, says answers must be diverse in modality and format, while each one stays a single verifiable value. It lists options by concept. Questions about a user can resolve to a user ID, user name, display name, first name, last name, email address or phone number. For a channel, the answer might be the channel ID, name or topic. A message question can end in a message ID, the message string, a timestamp, or just a month, day or year. Spreading your ten answers across these types would meet the guideline.